Claude Opus 4.7 can run with thinking off on Amazon Bedrock and the Claude API, yet it is missing from the shortest platform list for that Messages API feature. The short list names Claude Haiku 4.5, Sonnet 5 and Opus 4.8, along with three models limited to effort of `high` or below: Claude Sonnet 5.5 using `between_tools`, and Claude Haiku 5.5 and Claude Opus 5 using `disabled`. The platform it describes is Microsoft Foundry (hosted on Azure).